Model references in a codebase can be typed SDK constants, so a move from Claude Opus 4.8 to Claude Opus 5.5 may mean turning `Model.CLAUDE_OPUS_4_8` into `Model.CLAUDE_OPUS_5_5`. Files also differ in role: each is sorted as a caller, a model definer, or an opaque string reference ahead of any edit. The tool that does this sorting and then replaces the IDs, in every language it supports, is the `migrate` subcommand of the `claude-api` skill, invoked as `/claude-api migrate`.